**400 on session create after a model retirement**

*Session creation started returning 400 once a model was retired. My agent's main model is current, though. Only its advisor uses the retired one. Does that count?*

It does. In Claude Managed Agents (beta), creating a session fails with a 400 error if the agent version uses a retired model in either role: as the agent's model, or as its advisor, the second model that the agent consults.

Update the agent to replace the retired model. If you change the agent's `model`, resend the settings you want to keep, such as `effort`, `speed`, and `inference_geo`, because omitted ones reset. Also check whether your code pins an agent version when it creates sessions. If so, pin the new version, since the old one still uses the retired model.